# Worked example: from a one-off sweep to a weekday routine in Claude Cowork

Dana has just had Claude Cowork sweep her unread Slack, Microsoft Teams and Gmail messages into a topic-grouped list with reply drafts. She wants the same result waiting every morning.

**Tuning.** She drops an example she likes into her working folder, `Notes / Inbox-Sweeps`, so that Claude matches its structure and voice. She also adds "flag anything you're not confident about," which tells her where to start reviewing. Then she explains her own rules: the channels to include and the messages to skip.

**Saving a skill.** A skill stores how she does this task so that it runs with her standards from then on. She types:

```text
Make what we've done in this task so far into a skill called /message-sweep.
```

She reviews the skill, and since Claude may not have saved it already, she checks and saves it if needed.

**Scheduling.** Dana could open Scheduled in the sidebar, but she asks Claude directly:

```text
Set up a scheduled task: run /message-sweep every weekday at 8:00am against Slack, Teams, and Gmail, and post the topic-grouped sweep with drafts to me as a Slack DM.
```

From then on, `/message-sweep` runs each weekday at 8:00am against her live connectors, the links that give Claude access to those apps.

**Sharing.** The skill now holds Dana's channel list and skip rules. She shares it with teammates who follow the same channels, and they receive the same sorted morning. A person who joins the team later inherits her watch-list on the first day.